**Which C# properties become enums in v13 and which stay JSON**

When moving Claude API C# code from SDK v12 to v13, the question for each discriminating property is whether it sits on a union class or on one of the union's variant classes. On a variant, such as `TextBlock.Type`, it remains a `JsonElement`. On a union it becomes an `ApiEnum<string, T>`, and that holds even when the property is not called `Type`. Some unions distinguish their variants by `Name` or `Command`, one example being `BetaMemoryTool20250818Command.Command`.